A hobbyist runs a home server in a closet and installed a third-party secure shell program on his Mac because it supports an option he likes. Claude Desktop connects to the closet server, but the option seems to have no effect.

macOS can deny local network access to an `ssh` that isn't Apple's. When that happens to the first `ssh` on the `PATH` while `sshClientPath` is unset, Claude Desktop 2.9939.2 or later connects the SSH remote session with `/usr/bin/ssh` instead. The session then uses the authentication and `ssh_config` support of `/usr/bin/ssh`, which would explain the ignored option if that program lacks it. If the first `ssh` is a script, the script doesn't run for that connection. With `sshClientPath` set to a pinned program, Claude Desktop never runs another `ssh` program in its place.